To limit a TRES Finance ledger link to amounts of 100 or more, the value is `100,`; for 500 or less it is `,500`; and for a range with both bounds it is `100,500`. One comma is always present, even when a bound is missing.

```
?amountBetween=,500
```

Values of this `<min>,<max>` shape go in `amountBetween`, and its companion `amountAsset` carries one asset ID. The format is specified by tres-ledger-link, a skill in the TRES Finance plugin for Claude Code.